Declan inherited a set of Claude Tag integrations from a colleague who left. He has the Bundle's `capp_` identifier and knows which Slack workspace it should be removed from, but no record of the second identifier that the removal call asks for.

Detach Bundle, the beta Claude API organization endpoint `DELETE /v1/organizations/claude_tag/bundles/{bundle_id}/targets/{target_id}`, needs the identifier of the Bundle Target, the attachment between the Bundle and a Slack channel or workspace. That value starts with `btgt_`, and two endpoints return it: Attach Bundle and List Bundle Targets.

Since Declan did not make the original attachment, he can call List Bundle Targets to find the identifier. For future attachments, his tooling can save the `btgt_` value that Attach Bundle returns. The Slack workspace's own identifier cannot stand in for it.